**We tried a different Claude model in our cost experiments, the cost per task went up, and I'm ready to cross it off as too expensive. Anything I should rule out first?**

Rule out the prompt cache. Changing model or effort can silently invalidate a cache that was healthy a moment earlier, and the resulting cost regression looks like model behavior when it is really a caching problem. The cache is per model, and on the Messages API the top-level effort shapes the rendered prompt.

Check that breakpoints are set, the cached prefix has no dynamic content, and `cache_read_input_tokens` is nonzero. Repeat this at every step of the model × effort walk (your search across model and effort combinations) before trusting that step's cost figure.